A recipe app inherited two bulk tagging scripts from a contractor. One targets Claude Sonnet 4.5 and the other Claude Sonnet 4. The new maintainer wants to know how their prices compare and whether either is a sound base for the next run.

For asynchronous bulk jobs on the Message Batches API, where usage costs half the standard price, the two models carry the same listed rate: $1.50 / MTok input and $7.50 / MTok output, with MTok meaning million tokens.

Their availability differs. Claude Sonnet 4.5 is retired except on Amazon Bedrock (bedrock-runtime). Claude Sonnet 4 is retired except on Claude Models on Google Cloud (Google managed). Claude Sonnet 4.6 has the same batch price with no retirement note, and Claude Sonnet 5.6 costs $1 / MTok input and $5 / MTok output.